The Revnu connector, listed in the Claude marketplace, lets Claude delegate content, advertising, launch and customer work to the Revnu AI growth agent. Its listing names blog and social media posts, Google and Meta ad campaigns, and product launches. For a business's existing customers, it also names follow-ups, retention and upsell. Anything to publish, post, launch or send waits in the user's review queue for approval.